`permissions.deny` in Claude Code's managed settings can turn off Claude's WebFetch tool. For sessions behind a self-hosted Agent Proxy, add `WebFetch` to `permissions.deny`, and put the entry in the managed settings that reach those sessions. The sandbox's `deniedDomains` list is no substitute, since it applies to sandboxed shell commands and doesn't stop WebFetch from reaching hosts that the proxy allows.